**Plan: when a session runs into its budget, I interrupt to clear the current outcome, then start a cheaper one. Sound?**

That plan stalls at step one. In Claude Managed Agents (beta), `user.interrupt` normally marks the active outcome `interrupted` and leaves the session `idle`. A session paused at its session budget (`budget_reached`) behaves differently: the interrupt is accepted, so you see no error, but it is ignored. The current outcome stays active and is not marked `interrupted`, so code that waits for that result in response to this interrupt won't see it.

Step two fails as well. A session paused at its budget accepts only settle events, so a chained `user.define_outcome` returns a 400, and only one outcome can be active at a time anyway.